Claude Sonnet 5.5 (`claude-sonnet-5-5`) uses adaptive thinking when a Messages API request omits `thinking`, so a reply may be preceded by thinking. A developer who wants to remove that up-front portion keeps the effort level at `low`, `medium` or `high` and sends `thinking: {"type": "between_tools"}`. Nothing else belongs in that object, since the type takes no other field; `display` and `budget_tokens` both stay out. Reaching for `{"type": "disabled"}` instead fails on Claude Sonnet 5.5 with a 400 error.